**Decision guide: Claude Code and the Claude apps gateway behind a proxy**

Different proxy and gateway problems call for different tools, and some call for an upgrade instead of a setting.

| Situation | What to use | Arrived in |
|---|---|---|
| A proxy cuts compressed model responses off | `CLAUDE_CODE_DISABLE_RESPONSE_COMPRESSION` | 2.1.331 |
| Gateway sign-in should hand the proxy the identity provider's hostname | `CLAUDE_GATEWAY_IDP_CONNECT_BY_HOSTNAME=1` | 2.1.331 |
| The gateway must read groups from a list of objects | `oidc.groups_jsonpath` | 2.1.331 |
| Long conversations fail with a 413 | An upgrade | 2.1.332 |

Claude Code 2.1.331 is dated November 23, 2026, and 2.1.332 is dated November 25, 2026.

Choose the compression variable when you want Claude Code to ask for uncompressed model responses. Hold back on self-hosted runners and Remote Control, for which it was not yet advised at release. To recognize the symptom, note that a cut or damaged compressed response showed raw "ZlibError fetching" text until 2.1.332 made the turn end in plain words.

The hostname variable belongs to Claude apps gateways and works with `oidc.use_proxy: true`. Sign-in requests then hand the proxy an `https` identity provider's hostname, even with `NO_PROXY` set.

Use `oidc.groups_jsonpath` to take groups from the matching entries of a list of objects, and stay within the small subset of JSONPath (RFC 9535) that it supports.

The 413 case arose behind a proxy or gateway with a request size limit, where every message and `/compact` failed. Version 2.1.332 improved recovery for those conversations.